**Where does the `org:admin` token come from?**

*New to this. I was told I need an "org:admin OAuth token" before I can archive a service account in the Claude API. Where do I actually get one?*

There are two sources. The first is to log in from the command line and ask for that scope:

```bash
ant auth login --scope org:admin
```

The second is a workload identity federation (WIF) rule, which can also supply an OAuth access token with the `org:admin` scope. A token from either route satisfies the beta Archive Service Account endpoint (`POST /v1/organizations/service_accounts/{service_account_id}/archive`). An Admin API key is not a substitute, as this endpoint does not accept one.